In self-hosted Claude Managed Agents, a Git repository can be attached to a session so that the session starts with the repository already cloned in its sandbox. From that clone, the agent reads the code and pushes changes. Your self-hosted server sits between the sandbox and the Git host: it relays the Git traffic and adds your access token as the traffic passes through. Because the token is added on the way, it never enters the sandbox.